**Q: I found a Common Room plugin in Anthropic's knowledge-work-plugins repo. Does its outreach skill only help with emails?**

No, it covers three channels. The Common Room plugin is a partner-built plugin in Anthropic's knowledge-work-plugins GitHub repository that connects Claude to Common Room's MCP server. Its compose-outreach skill includes an outreach formats guide, the file `outreach-formats-guide.md`, which sets guidelines for email, call scripts and LinkedIn messages. Each channel has its own structure and its own limit: emails are measured in sentences, call scripts in seconds per part, and LinkedIn messages in characters. The same guide also holds a table that matches tone to the context of the outreach and a list of things to avoid on every channel.